`match.claims` on an `anthropic_federation_rule` (Anthropic Terraform provider, Claude API) can limit authentication to GitHub Actions runs started by a push to one repository's main branch. Four claims do it, as shown below. The rule checks claims rather than the token's subject because GitHub Actions writes the subject in more than one format.

```hcl
match = {
  claims = {
    repository_id       = var.github_repository_id
    repository_owner_id = var.github_repository_owner_id
    ref                 = "refs/heads/main"
    event_name          = "push"
  }
}
```